**Code Review: Setup Notes for a RAG Service That Calls Claude Through Bedrock**

A pull request adds these notes for a Retrieval Augmented Generation (RAG) service, which retrieves documents using Voyage AI embeddings and passes them to Claude through the Bedrock API.

```
# Setup
# 1. Create an Anthropic account and get an API key.
# 2. See which models are available:
aws bedrock list-foundation-models
# 3. Embed questions and knowledge base passages with identical settings.
```

The review comments rely on reference answers in the Claude Cookbook's RAG guide of July 2, 2024.

**Comment on step 1.** An Anthropic account and API key belong to Anthropic's direct API. This service goes through Bedrock, where authentication and setup work differently. Please replace the line with the two Bedrock requirements: configure the AWS CLI and install a Bedrock SDK.

**Comment on step 2.** The command name is right, but it does not say which region or provider we care about. To see the Anthropic models available in a region, pass `--region` and `--by-provider anthropic`:

```
aws bedrock list-foundation-models --region us-west-2 --by-provider anthropic
```

Here `us-west-2` is an example, so substitute the region where the service runs. A query parameter on the same command returns the model IDs.

**Comment on step 3.** The embedding call accepts `input_type`, which tells it whether the text is a query or a document. Its possible values are `"query"` and `"document"`. The notes should say that user questions are sent with `"query"` and knowledge base passages with `"document"`.